A product analyst at a garden-tools company asked Claude to search the web for figures on how many households keep a vegetable plot. The answer offered one striking percentage, and she wanted it on the first slide of Monday's presentation, though she had no idea who had been surveyed.

With web search, the quality of Claude's responses depends on the underlying sources that it references. A number drawn from a weak page does not become stronger by appearing in Claude's summary. Checking the original content also helps a reader identify information that might be misinterpreted without its full context. So the analyst should open the page that Claude cited for the percentage, judge whether it is credible, and read the surrounding text to learn what the figure measures. Only then does she know whether it supports the claim on her slide.